**Auto mode as the starting mode**

**Auto mode**, once an administrator sets it to **Allowed** on the Claude for Government Config page, also changes how new sessions begin. New Code sessions in Claude Desktop 2.9939.2 or later start in Auto mode, as do new interactive sessions in the Claude Code command-line tool 2.1.283 or later. This holds only on models that support Auto mode, and only when no other mode is chosen.